After archiving an MCP tunnel with `POST /v1/organizations/tunnels/{tunnel_id}/archive`, a deprecated beta endpoint of the Claude Admin API, the caller receives a description of that tunnel. The response gives its ID in `id`, its timestamps in `created_at` and `archived_at`, its human-readable name in `display_name`, its hostname in `domain` and its Workspace in `workspace_id`. A `type` field is also present and always holds `"tunnel"`. Together these seven fields make up a `BetaOrganizationTunnel` object.